**Local Claude Code settings in Claude Tag**

Local Claude Code settings never load into a Claude Tag session. That covers the `~/.claude` directory, a personal `settings.json`, the shell environment and MCP servers configured locally. A session started by tagging `@Claude` in Slack runs in a sandbox, and the sandbox can't read the user's machine. These settings keep working when the user runs Claude Code in the terminal. Most of them have a counterpart that an admin sets for the whole channel, while a few have none.